**Q: I'm writing a parser for effort support in Claude's beta Models API. There are just low, medium and high levels, and none of them can be null, correct?**

Neither part is correct. The `BetaEffortCapability` object, which describes effort (reasoning_effort) support, has entries for five levels: `low`, `medium`, `high`, `xhigh` and `max`. It also has an overall `supported` boolean.

Four of the entries, `low`, `medium`, `high` and `max`, are always `BetaCapabilitySupport` objects with a single `supported` boolean. The `xhigh` entry is the exception, because it can be either that object or null. With illustrative values:

```json
{
  "low": { "supported": true },
  "medium": { "supported": true },
  "high": { "supported": true },
  "xhigh": null,
  "max": { "supported": true },
  "supported": true
}
```